The `launch-review` skill, part of the product-legal plugin in Anthropic's claude-for-legal repository, covers AI vendors in its handoff to AI governance. That handoff applies to launches in which the review detected an AI component. If such a launch involves a new AI vendor, Claude is told to run this command, with the vendor agreement as its argument:

```
/ai-governance-legal:vendor-ai-review [vendor agreement]
```